A marketing copywriter asks an AI system for a tagline, dislikes the result, types "try again," and repeats this until he gives up. He never says what was wrong or adds to his request.

What he is missing is the inner loop of Anthropic's 4D Framework for AI Fluency. The inner loop pairs two competencies, Description and Discernment, and runs inside the work. It has three moves: describing what you want, evaluating what comes back, and refining. Applied to the tagline, he first describes what he is after, then judges the draft that returns, then revises his request based on that judgment and goes around again. An exercise in Claude Academy's AI Fluency for Creative Work course also asks learners to locate where this loop breaks down in their own collaborations.